Game development, monetization, and performance optimization are the three areas addressed by the curated skills in one plugin for Claude Code. A developer looking for skills in those areas for a Unity project can find them in the plugin simply named Unity. Its listing, at claude.com/marketplace/plugins/unity on the Claude marketplace, describes it as "Unity's official plugin for Claude Code."